A provider test, and not a `tools/tfcompat` check, is what reviewers request for a break that happens while the Anthropic Terraform provider is talking to the API and that CI's `breaking-changes` job therefore cannot see at all. The job runs `tools/tfcompat`, which validates and plans but never applies. The direction to ask for a provider test in this situation is given in REVIEW.md of the anthropics/terraform-provider-anthropic repository.